**Imports and constructor in `chatbot.py`**

`chatbot.py` is the Python module that defines `ChatBot` in Anthropic's customer support agent guide. From `config` it takes `IDENTITY` (the system prompt), `TOOLS`, `MODEL` and `get_quote`. It also imports `Anthropic` from `anthropic` and `load_dotenv` from `dotenv`. The constructor builds the Claude API client without arguments and keeps the session state, which holds the message history.

```python
from config import IDENTITY, TOOLS, MODEL, get_quote
from anthropic import Anthropic
from dotenv import load_dotenv

load_dotenv()


class ChatBot:
    def __init__(self, session_state):
        self.anthropic = Anthropic()
        self.session_state = session_state
```